`enqueued_batch_requests` is the only limiter on the `batch` entry in Anthropic's example response from the Claude Rate Limits API organization endpoint. The entry's group has `"type": "batch"` and an `id` but no `display_name`, and its `models` field is `null`. The value shown is a sample:

```json
{
  "id": "rlt_01EyY8kq14eviKJPgepbgBH4",
  "type": "rate_limit",
  "group": { "type": "batch", "id": "rlg_01Wn3pBz6kCg9vHtQ7mLxD5a" },
  "models": null,
  "limits": [{ "type": "enqueued_batch_requests", "value": 500000 }]
}
```

Python code that joins model names should first test `if entry.models`, because entries like this one have no names to join.